Halima, a wedding photographer, asks Claude to check a venue's agreement that she believes is in her email. She set up Anthropic's Small Business plugin recently and never linked her mailbox, so she isn't sure the request can work.

The plugin's contract-review skill plans for two cases: Gmail is not connected, or the search finds no matching attachment. In either one, it tells Claude to fall back to this message:

```
"I didn't find a recent contract attachment in Gmail — can you forward it or attach the file directly?"
```

Halima's case is the first of the two. She has the options that the message names: forward the agreement, or attach the file directly. The plugin's skills still work with no tools connected, including from an uploaded PDF or a pasted email, so a missing Gmail connection doesn't end the review.